# Worked example: two users meet a plugin suggestion

This example follows two people through Sign in with Claude, the beta feature Anthropic released on December 16, 2026. Both are on eligible plans: the beta is available on Free, Pro, Max, Ultra and Team.

**A new user.** Dana, on the Free plan, is drafting a paper in a chat with Claude and needs citations. Claude can suggest a relevant plugin, meaning a connection to an outside app or tool, at the moment it is needed, and here it suggests a research database. Dana has never used the product, and new users often need an account first. If the plugin supports Sign in with Claude, she can create one with her Claude account. This is the case Anthropic has in mind when it says the feature helps developers acquire new users: a first try gets easier, so fewer people drop off at sign-up.

**An existing user.** Omar, on the Pro plan, already has an Evernote account. He can link to it with his Claude account. Anthropic says this path helps developers get more existing users connected.

**Checking support.** Both outcomes depend on the plugin being supported. At the beta launch, the option covered plugins from Airtable, Apollo, Clerk, Consensus, Descript, Evernote, Harvest, HyperFrames, Lucid, monday.com, Netlify, Runway, Sentry, Supabase, Supermetrics, Vercel, vidIQ, Webflow, Wix, WordPress.com, Zapier and Zoho. Had Omar wanted HubSpot or Plaud that day, he would have had to wait, because Anthropic listed those two as coming soon.